**`claude --debug` for mod problems**

Starting Claude Code with the `--debug` flag produces a debug log:

```bash
claude --debug
```

That log is where Claude Code writes its one-line report about a mod problem in any interactive session that doesn't hot-reload a plugin directory. A typical example is a session running a mod you installed from a marketplace. The line names the mod and covers cases such as a code error that blocks loading or a skipped hook.